**Rewriting the workspace lists in a live CMEK key policy on Claude Platform on AWS. Gotchas?**

Two rules apply to the policy of a customer-managed encryption key (CMEK).

First, every workspace list must include all workspaces the key is already attached to. That goes for the compartment IDs under `StringEquals` and for any array of full workspace ARNs used as the `aws:SourceArn` value. With one workspace attached and another on the way, the compartment list holds both:

```json
"StringEquals": {
  "kms:EncryptionContext:anthropic:compartment_uuid": [
    "<ATTACHED_COMPARTMENT_UUID>",
    "<NEW_COMPARTMENT_UUID>"
  ]
}
```

Second, don't use IP-based restrictions in the key policy.